**Q: Our CI image is minimal and has no `jq`. Can I still pull individual values out of Claude API responses when scripting with Anthropic's `ant` CLI?**

Yes, `ant` has field extraction built in, so the image can stay as it is. Add the `--transform` flag to the command and give it a path to the field you want, and the CLI extracts that field from the response. The path is written in GJSON, a path syntax for selecting values inside a JSON document. Keep that in mind if you are porting an older `curl` pipeline: the selector you pass to `--transform` is a GJSON path, so write it in that syntax when you drop the `jq` step.